**Standard chunking and its weakness**

Standard chunking breaks an original document into pieces, called chunks, that are stored in a vector database for retrieval-augmented generation (RAG). After the split, an individual chunk carries no record of where it came from or how it relates to the rest of the document. Because that contextual information is missing, retrieval accuracy can suffer. Contextual retrieval with Claude is a technique meant to address this shortcoming.